After an Artifact's owner has their account deleted, `GET /v1/compliance/apps/code/artifacts` in the Claude Compliance API stops returning the owner's `id` and `email_address` pair: the `user` object becomes null. It is also null when the owner no longer belongs to an organization the key may read, or when an agent session published the Artifact. One identifier outlasts both account deletion and departure from every organization under the parent, and is null for agent-session Artifacts rather than user-published ones: `owner_user_id`.